**`default` and `slack_default` under `sources.model` and `sources.reply_mode`**

`default` and `slack_default` are two of the six settings levels nested under `sources.model` and `sources.reply_mode` in `anthropic_beta_claude_tag_slack_channel`, the Anthropic Terraform provider's data source for a Slack channel set up for Claude Tag. Their nested schemas list no attributes. This sets them apart from `slack_channel`, `slack_grid_channel`, `slack_parent_channel` and `slack_workspace`, each of which carries an identifier.

```
sources.model.default              # no attributes
sources.model.slack_default        # no attributes
sources.reply_mode.default         # no attributes
sources.reply_mode.slack_default   # no attributes
```